**I've seen both 2.8 and 3.1 given as the caching saving for Claude Sonnet 5.5 at `high` effort. Typo?**

Each number is correct for a different cache-read price. The caching factor is what a workload would cost without prompt caching divided by what it costs as a customer's organization is metered. On Anthropic's 478-problem SWE-bench Pro coding subset, Claude Sonnet 5.5 at `high` effort has a factor of 2.8 at the launch cache-read price of $0.20 USD per million tokens. At $0.10 USD per million tokens, the factor is 3.1. The token counts are the same in both cases. A cheaper cache read lowers the metered cost that you divide by, while the uncached cost contains no cache reads and stays put, so the saving rises.